Electricity and gas rates from major Dutch suppliers can be compared through a Claude marketplace plugin that also offers recommendations tailored to a user's consumption or needs and shows interactive comparison widgets right in the chat. These three capabilities appear under the Dutch heading "Belangrijkste functies", meaning key features, in the listing for the plugin Overstappen.nl.